**Filling in a config file: exact beta string for Managed Agents, and which platforms it applies to?**

The beta header value for Claude Managed Agents is:

```
managed-agents-2026-04-01
```

Copy it exactly, including the date portion. The feature's status is beta, and it has two supported platforms: the Claude API and Claude Platform on AWS. It is in beta on both, so neither one offers it under a different status. If your config carries a platform setting, those two are the supported choices for Managed Agents, and any internal notes should label the feature as beta whichever of them you use.